A consultant built a reusable helpdesk agent that uploads only the newest messages each turn. He is about to deploy it under several clients' own Claude Platform organizations and assumes the same request code will suit all of them.

The small uploads come from Message Threads, a beta of the Claude Messages API that keeps a conversation server-side through the `thread` request field and the `message-threads-2026-08-12` header. Support depends partly on organization settings. Message threads are not supported for organizations that have HIPAA readiness enabled, or for organizations that have Inference hooks enabled. Either setting is enough to rule them out.

Thread use should be a per-deployment switch in his agent. Where one of those settings is on, the agent leaves `thread` out and sends the full `messages`, `system` and `tools` on every request. Threads don't change pricing or rate limits, so that path differs in neither.